`"default"` is the sole string value allowed in the `fallbacks` field of server-side fallback, the Claude API beta that retries refusals on another model. With the header `server-side-fallback-2026-07-01`, this is valid:

```json
{ "fallbacks": "default" }
```

Every other string is rejected with a 400 `invalid_request_error`:

```text
fallbacks: Input should be a valid array
```

The alternative to `"default"` is a list of entries.